During code review for a pub-quiz generator, a colleague suggests tightening the truncation test so that only one stop reason is accepted on turns with tool calls. The author wonders whether the second allowed value is a leftover.

It is needed. In a streaming loop over the Claude TypeScript SDK's beta tool runner, `pause_turn` is a safe stop reason just like `tool_use`, and it does not indicate a cut-off tool input. Starting with `@anthropic-ai/sdk` 0.121.0, the runner resumes a `pause_turn` by itself, so the quiz generator only has to let that turn pass. Dropping the value would make the loop throw on turns that should continue.

```typescript
// TruncatedToolInput is the app's own Error subclass
const hasToolUse = message.content.some((b) => b.type === "tool_use");
if (hasToolUse && message.stop_reason !== "tool_use" && message.stop_reason !== "pause_turn") {
  throw new TruncatedToolInput(`tool input cut off by ${message.stop_reason}`);
}
```